Users of Priya's on-call assistant complain that it asks them to sign in again whenever an MCP server reshapes one of its alerts. Her client SDK code treats every ended subscription as lost permission, even though nothing about the user's access has changed.

The MCP Events extension (SEP-3415, Final, created 2026-10-05) keeps these cases apart. When a server ends a subscription because the event type was removed or its schema was changed incompatibly in place, the error is not `Forbidden`, since the principal (the identity under which the client is authorized) has the same access as before. The error is `NotFound` for a removal and `Unsupported` for an in-place change.

On such a termination, Priya's SDK fetches `events/list` again and resubscribes against the current descriptor, which holds the type's `description`, `delivery`, `inputSchema` and `payloadSchema`. It does not handle the termination as an authorization failure.